**Adding lines at a chosen position in a file**

Some edits add content at a known place, such as a comment above a function. Claude describes that kind of edit with the file in `path`, the position in `insert_line`, and the new content in `insert_text`. The new text lands after the numbered line. In the Claude Messages API, such a request has `command` set to `insert`, one of the commands of the text editor tool named `str_replace_based_edit_tool`.

```json
{
  "command": "insert",
  "path": "primes.py",
  "insert_line": 15,
  "insert_text": "# Prime list helper\n"
}
```